After years on PostgreSQL, a data engineer at an energy utility has moved meter readings into Snowflake. His instinct is to add indexes to the huge readings table, and he also keeps re-running one expensive query just to look at its output again. The Snowflake performance tips in the sql-queries skill, part of Anthropic's Data Analyst plugin, point elsewhere. On large tables they call for clustering keys, not traditional indexes, and for filtering on the clustering key columns so that partition pruning skips data the query does not need. For the repeated query, `RESULT_SCAN(LAST_QUERY_ID())` avoids running it again. The skill also says to set a warehouse size that fits the query's complexity, and to use transient tables for staging or temporary data, such as his intermediate loads.